A freelance developer named Ingrid is building an interactive booking form that renders inside Claude. She has run into behavior that looks like a bug in the `@modelcontextprotocol/ext-apps` package, and she also keeps a text file of small improvements she wishes it had. So far both have stayed on her laptop.

Her form is an MCP App, built on MCP Apps, the Model Context Protocol extension for interactive UI applications. The extension is under active development, and both problems and improvement ideas are reported the same way: by opening an issue on the ext-apps GitHub repository at https://github.com/modelcontextprotocol/ext-apps/issues. Ingrid can file the bug there, along with the suggestions from her list. A broader conversation about where the extension is heading belongs instead in the repository's GitHub Discussions.